**Can a role-restricted person get around the block by not tagging Claude, or by replying in a thread that an allowed teammate started?**

Neither route works. When **Restrict to roles with Claude Tag access** is on for an Enterprise organization, a member whose roles lack the **Claude Tag in Slack** capability is skipped by automatic replies. In Slack channels where Claude Tag responds without being tagged, that member's messages never trigger a response.

In a thread started by an allowed member, the restricted member's replies do reach Claude, but they arrive marked as coming from someone who can't use it. Claude can read those replies as context for the conversation, and it doesn't act on them as requests.